# The switches that control Inference hooks

Inference hooks, available to Claude Enterprise organizations, send chosen content to the organization's own AI security server and hold it for an allow or deny verdict before Claude processes it. One main control and four switches decide what reaches that server.

**Enforce verdicts** sits above the rest. While it is off, none of the four switches sends anything. Turning it off halts every check and preserves the configuration. Changes to it or to the switches need about a minute to reach every Anthropic server, and requests already in flight when enforcement changes finish under the previous setting.

Two switches start on. **Check prompts and tool calls** sends each prompt to the server. **Validate tool calls** adds the tool calls from each of Claude's responses and waits for a verdict before they run. The second depends on the first: with prompt checking off, it appears off and cannot be changed.

The two file switches (file checks are in beta) start off. **Check files** sends a file frame, the request describing a file, for each covered file and waits for the verdict. Some uploads are not covered. **Send file content** can be enabled only while **Check files** is on. It places the whole file in the frame where the upload route can send it, which can include parts the app doesn't show. Enable it only if the server needs the bytes and accepts request bodies up to 64 MiB, or lower **Largest file size (MB)** so frames fit.

Disabling **Check files** also disables **Send file content** and removes the size limit. Re-enabling it leaves content sending off.

Organizations on a HIPAA-ready Enterprise plan, along with a few other organization types, don't see the file settings and can't turn off prompt checking. Moving to that plan removes existing file checks without any notice on the settings page.